# Exercise: predict which Claude API keys survive each event

Tomás belongs to a Claude Console organization and has created four API keys. Work out the state of each key after the two events below, then compare with the answers.

- **Key A** is a personal key, linked to his own account.
- **Key B** is a service account key. A service account (`svac_...`) is a non-human identity that such keys act as.
- **Key C** is a workspace API key in a workspace for staging traffic.
- **Key D** is a key in the Claude Code workspace.

**Event 1.** An admin removes Tomás from the organization through the Claude Admin API.

**Event 2.** A week later, the admin archives the service account behind Key B.

## Answers

| Key | After event 1 | After event 2 |
| --- | --- | --- |
| A | Stopped | Stopped |
| B | Working | Stopped |
| C | Working | Working |
| D | Stopped | Stopped |

Key A fails at the first event because a personal key works only while its user remains in the organization.

Key B ignores the first event. Its fate follows the service account, so the departure of the person who created it changes nothing, while archiving the account ends it.

Key C passes through both events, since workspace API keys continue to work after a user's removal.

Key D is the one most likely to be confused with Key C. In the Claude Code workspace, every key is bound to the member who created it, and it stops when that member is removed.

Removing Tomás therefore disables two of his four keys. If the other two shouldn't outlive his membership, they need separate action.